After an owner spends twenty minutes doing a task with Claude and asks it to remember how, a reply such as "Let's start by understanding your workflow" suggests nobody was listening. The better response summarizes the steps, adds the rules that emerged when the owner corrected Claude, and ends with "Right?" so the owner can confirm. The conversation itself serves as the specification, and the corrections supply the business rules. Anthropic gives Claude this guidance in `gotchas.md`, a reference file of the Small Business plugin's build-agent skill.